**How to Fill In Section 3, Objectives and Endpoints, of the clinical-trial-protocol Skill's FDA Template**

These steps follow `FDA-Clinical-Protocol-Template.md`, the Phase 2 and 3 protocol template in the clinical-trial-protocol skill of Anthropic's anthropics/healthcare repository.

1. **Use the table format.** Section 3 is written as a table that describes the objectives, the endpoints and the justification for selecting those endpoints. Its purpose is to make clear how the primary and secondary endpoints link to achieving the primary and secondary objectives, and why each endpoint was chosen.

2. **Write each objective as a statement of purpose.** An objective is the purpose for performing the study in terms of the scientific question to be answered. Phrase it with words such as "to assess," "to determine," "to compare" or "to evaluate." Include the general purpose (efficacy, effectiveness, safety), the specific purpose, or both. The template's examples of a specific purpose are dose-response, superiority to placebo, and the effect of an intervention on disease incidence, disease severity or health behavior.

3. **Choose endpoints that correspond to the objectives.** An endpoint is a specific measurement or observation used to assess the effect of the study variable, meaning the study intervention. Prioritize the endpoints and match them to the objectives and to the hypotheses being tested.

4. **Define each endpoint succinctly but precisely.** An endpoint might be a specific laboratory test that defines safety or efficacy, a clinical assessment of disease status, an assessment of psychological characteristics, a patient-reported outcome, a behavior or a health outcome.

5. **State when it is measured.** Name the study visits or time points at which data will be recorded or samples obtained.

6. **Describe adjudication.** If it applies, explain how the endpoints will be adjudicated.